Sending a first message to Claude Platform on AWS from Python takes three steps. Add the SDK's `aws` extra by running `pip install -U "anthropic[aws]"`. Put the region in `AWS_REGION` and the workspace ID in `ANTHROPIC_AWS_WORKSPACE_ID`. Then make the request with a bare model ID through the class that picks those values up, `AnthropicAWS`:

```python
from anthropic import AnthropicAWS

client = AnthropicAWS()  # region and workspace ID come from the environment
client.messages.create(
    model="claude-opus-5-6",
    max_tokens=1024,
    messages=[{"role": "user", "content": "Name three rivers."}],
)
```